**Hi! Adding upload scanning to our Inference hooks server. I remember the timeout defaulting to 5 seconds. Is that what files get, and can we raise it?**

The 5,000ms default belongs to prompts and tool call frames. File frames in Inference hooks (Claude Enterprise only) have a separate setting named **File verdict timeout (ms)**. Its range is 1 to 10,000ms and its default is 10,000ms, which is already the ceiling, so you can lower it but not raise it.

Your scanner doesn't get all of that time. Sending the frame to your AI security server counts against the timeout, so a large frame crossing a slow link can time out.